**Q: In Claude Code's vim mode I hit `k` one time too many and an old prompt appeared. Did I break something? Also, does the left arrow still do its special thing in NORMAL mode?**

Nothing broke. In vim NORMAL mode, `j` and `k` normally move the cursor down and up. When the cursor is at the beginning or end of the input and has nowhere further to go, `j`/`k` and the `↑`/`↓` arrow keys navigate your command history instead. That is why an earlier prompt showed up.

As for the left arrow, yes. Pressing `←` on an empty prompt opens agent view, and it does so from NORMAL mode as well as from INSERT mode.